Will the Claude SDK still load a profile config that was typed by hand with no format number in it? Yes, it treats such a file as the current version. In files that the SDK writes, whether config or credentials, the number is added automatically as a top-level `major.minor` string, for example `"1.0"`. The field that holds it in an Anthropic profile, the named configuration also read by the `ant` CLI, is `version`.